**I connected a connector on claude.ai, but my running Claude Code session doesn't have its tools. Do I have to restart everything?**

A restart isn't your only option. After adding a claude.ai connector, which is an MCP (Model Context Protocol) server on your claude.ai account, for example with `claude mcp add --web`, run this in the open Claude Code session:

```
/reload-plugins
```

Despite its name, that command reloads connectors too. Starting a new session works as well. Either way, confirm the result afterward:

```
/mcp
```

The connector should be in the list. Keep in mind that Claude Code fetches claude.ai connectors only when your active authentication method is a claude.ai subscription login, and `/status` shows which method is active.